**Dropping the credentials form later**

Customers of Samir's shift-scheduling product have been typing an OAuth client ID and secret when they add his Claude connector. He now wants to stop asking, and he needs to know what happens to the restaurants already connected.

His listing uses `custom_connection`, the authentication type where credentials are entered at connection time. If the connector later stops asking for credentials, connections already made with user-entered credentials keep using them. Those restaurants' OAuth clients remain in use, so Samir shouldn't treat them as retired.

The form doesn't vanish everywhere at once either. An organization keeps it until no one in that organization still has the connector, so a restaurant group with even one person holding the connector continues to see the form.